Onboarding has stalled at a company that licenses a tour-booking assistant to hotels. Its signup job gives each new hotel its own compartment on Claude Platform, and since this morning every attempt has failed with status `400` and this message:

```
Workspace limit reached
```

The compartments are workspaces, the units that separate projects, environments or teams within a Claude Platform organization. The error appears when an organization tries to create a workspace while it already holds the maximum number. That maximum is 1,000 by default. The count leaves out archived workspaces and the default workspace, so the company has reached the cap with its other workspaces alone.

When an organization needs more workspaces than the limit allows, the route is to contact its account team.